Customers of a moving company describe their belongings in a running chat with Claude. Most turns are short, but a garage or attic can arrive as 25 separate content blocks at once. The developer wants those big turns to keep reusing earlier text.

Prompt caching in the Claude Messages API writes an entry only at a breakpoint, a block marked with `cache_control`, and each breakpoint looks back at most 20 positions. When growth pushes the breakpoint 20 or more blocks past the last cache write, the window misses that write.

The remedy is a second `cache_control` breakpoint closer to that position, included from the start. Timing matters because the lookback finds only entries that earlier requests already wrote: a write has to accumulate at that position before it is needed. Up to 4 breakpoints are allowed per request, and adding them does not raise the cost.